The ip-legal `/clearance` skill, found in Anthropic's claude-for-legal repository, sets a format for reporting its knockout check, the review of intrinsic trademark bars such as generic or descriptive. For each category, Claude writes either "no issue identified" or a specific flag with a one-line reason. The skill adds two prohibitions: "Don't produce a blank table of passes" and "Do not rationalize away a clear issue."